A developer at a travel startup checks his itinerary prompt by pasting in three favorite trips by hand and skimming what Claude returns through Vertex AI. A colleague has suggested wrapping parts of the prompt in tags, but he cannot tell whether that would help or where to begin.

Claude Academy's course Claude with Google Cloud's Vertex AI links two activities that fit his problem. Prompt evaluation is the automated testing of prompts, and it replaces his manual spot checks. It leads into prompt engineering practices, one of which is structuring a prompt with XML tags. So he first sets up automated tests for the itinerary prompt, and then he tries the XML structure as an improvement whose effect those tests can measure.